Permission to flip the **Compliance API** toggle on Claude Platform on AWS comes from IAM. The toggle sits on the Claude Console's Compliance page and turns on the API needed to read the Activity Feed. One route to the permission is the `AnthropicFullAccess` policy, which includes it. The underlying requirement is that the principal has the action `aws-external-anthropic:UpdateComplianceSettings` on `Resource: "*"`.